**Tailing a thread from the terminal with AWS credentials**

During an on-call shift, Samira wants to watch what an agent thread is doing. She has no application code nearby, only a shell with her AWS access key, secret key and session token exported. The agent runs on Claude Managed Agents (beta) on Amazon Bedrock.

A single curl call to the Stream Session Thread Events endpoint does the job. The request is signed with AWS SigV4, Amazon's request-signing scheme, through curl's `--aws-sigv4` option:

```bash
curl https://bedrock.$AWS_REGION.amazonaws.com/anthropic/v1/sessions/$SESSION_ID/threads/$THREAD_ID/stream \
    -H 'anthropic-version: 2026-10-21' \
    -H 'anthropic-beta: managed-agents-2026-04-01' \
    --aws-sigv4 "aws:amz:$AWS_REGION:bedrock" \
    --user "$AWS_ACCESS_KEY_ID:$AWS_SECRET_ACCESS_KEY" \
    -H "x-amz-security-token: $AWS_SESSION_TOKEN"
```

The region appears in both the host name and the signing string, which ends in `bedrock`. `--user` supplies the key pair, and `x-amz-security-token` carries the session token. Once Samira sets `AWS_REGION`, `SESSION_ID` and `THREAD_ID`, the thread's events arrive as server-sent events.